Linking an organization in Anthropic's Verification Portal, or creating one there, typically involves stating that it processes no protected health information (PHI). That statement is retained. From then on HIPAA readiness is unavailable to the organization, and undoing the statement takes Anthropic support. Undoing it carries risk: API requests from the organization can begin to fail, and its access to Enterprise Frontier Safeguards (EFS, in beta on Claude Platform) can end. The retained confirmation is known as the no-PHI record.